# Populating the prompt cache without a response in a Claude batch

Sometimes a developer wants a request in a Claude Message Batch to fill the prompt cache and produce no generated text. The Message Batches API supports this through the output token limit: at its lowest allowed value, no response is generated, yet the prompt cache is still populated. To get this behavior, give the `max_tokens` field in that request's `params` the value zero, written as `"max_tokens": 0`.